A platform that makes Claude API requests for its own customers needs an ID to attach to the requests it sends for each one. That ID comes from registering the end customer with Anthropic, and the registration is a POST to the path `/v1/user_profiles`. The operation is named Create User Profile, and it belongs to the beta part of the Claude API. Each call registers one end customer and returns that customer's profile ID.